Compliance API sandboxes come in two sizes. The smaller one is an eligible standalone Claude Console test organization: an organization admin enables the API and queries the Activity Feed with a new Admin API key, with no Claude Enterprise organization involved. The larger one tests every endpoint. It links a Claude Enterprise sandbox organization and a Claude Console organization under the same parent, and uses a Compliance Access Key for the chat, file, project, and session endpoints.